A graduate student in health informatics is studying how Anthropic organized its healthcare package. She opens the main folder, sees three subfolders, and cannot tell how their contents differ.

In the GitHub repository anthropics/healthcare, the Claude for Healthcare plugin lives in `plugins/healthcare/`, and its README gives each subfolder a role:

- `skills/` holds procedures that Claude reads.
- `agents/` holds specialists for narrow judgments.
- `workflows/` holds pipeline jobs, which are run via `/workflows`.

Alongside them sits the `.mcp.json` file, which references the plugin's hosted MCP servers. To read a procedure, she looks in `skills/`. To see a specialist meant for a narrow judgment, she looks in `agents/`. To run a pipeline job from `workflows/`, she uses this command:

```
/workflows
```